A team writing infrastructure templates for a multiplayer game's chat moderator deploys on two clouds. Their template has a single dropdown for how requests get routed geographically, and they need to know which values each cloud offers for Claude.

Amazon Bedrock provides two endpoint types for Claude Sonnet 4.5 and later. Global endpoints use dynamic routing, and regional endpoints provide guaranteed data routing. A deployment that should be tied to a region uses the regional type, and one that can be routed dynamically uses the global type.

Claude Models on Google Cloud (Google managed) offers three types: global, multi-region and regional endpoints.

One shared dropdown therefore doesn't fit. The Bedrock template needs global and regional options, valid for Claude Sonnet 4.5 and later, while the Google managed template adds multi-region as a third choice.